An onboarding script that invites a person to a Claude Console organization and immediately tries to promote them, or add them to a workspace, has nothing to act on yet. A pending Admin API invite is not a user; the person becomes one by accepting. Both steps should be skipped until a lookup by address returns a match. In the Anthropic Python SDK (1.1.0 or later), that lookup is `users.list()` filtered by `email`:

```python
matches = client.beta.organization.users.list(email="new.teammate@example.com")
teammate = next(iter(matches), None)  # None until the invite is accepted
```